The `agents` list of a `coordinator`-type agent in Claude Managed Agents (beta) is where that older type holds its advisor, the model consulted mid-turn for guidance. Removing the advisor takes one of two updates. The first resends the `multiagent` block, with its type still `coordinator`, and with the advisor entry taken out of `agents`. The second, `"multiagent": null`, applies when the advisor was the list's only entry. Sending a `multiagent_20261001` block instead would replace the whole block and drop the list.